An assistant at a jewelry brand has merged slides from three colleagues into one presentation, and the lettering is inconsistent. Some titles are heavy, some are thin, and the paragraphs appear in several typefaces. She needs one rule for titles and one for running text.

The team had agreed on Midnight Galaxy, a dramatic, cosmic theme defined in the theme-factory skill of Anthropic's anthropics/skills GitHub repository. Its typography stays within a single font family. Headers use FreeSans Bold, and body text uses FreeSans.

She goes through the deck, setting every header in FreeSans Bold and every paragraph in FreeSans. If a colleague questions the choice, both fonts are listed under Typography in `skills/theme-factory/themes/midnight-galaxy.md`.